`managedMcpServers`, the server-managed settings key that provides an organization's remote MCP servers in Claude Code v2.1.259 or later, isn't applied from cache until the session's fetch confirms the payload. Claude Code waits up to 30 seconds for that fetch before it connects MCP servers. Should the fetch fail or time out, the session starts without the organization's servers and `/status` reports this. The servers connect once a later fetch confirms them.